**Can one Claude model get help from a smarter one partway through its answer? I don't know what that would be called.**

That is the advisor tool on the Claude API, launched in beta on April 9, 2026. It gave two models distinct roles. The executor was the faster model of the pair. The advisor was a higher-intelligence model that provided strategic guidance mid-generation, meaning while the output was still being produced.

The pairing was aimed at long-horizon agentic workloads, with the executor handling the bulk of token generation. Because the feature launched as a beta, requests had to include this beta header:

```
advisor-tool-2026-03-01
```